Marisol runs operations at a logistics company that has just begun a trial of an AI tool. She isn't sure how often to look at the numbers, and her colleagues are already forming opinions from hallway talk.

Anthropic's Enterprise AI Transformation Guide, in "Step 1: Lay the foundation," gives a rhythm for this. Track the pilot's success metrics weekly to catch issues early. Review them monthly to identify trends. Then adjust the approach based on data rather than assumptions. The metrics in question typically span four dimensions: adoption, efficiency, quality and satisfaction. According to the guide, working this way creates accountability while building confidence in the organization's AI initiatives. Marisol can therefore use the weekly check to spot problems and the monthly review to see direction.